**`max_tokens` headroom at high effort on Claude Sonnet 5**

The `max_tokens` parameter caps total output in the Claude API, and it needs headroom for thinking and tool calls when Claude Sonnet 5 runs at `high`, `xhigh` or `max` effort. On long tasks, adaptive thinking can consume a large share of the budget. A tight limit may yield a response made almost entirely of thinking, then a truncated answer and `stop_reason: "max_tokens"`. Raising `max_tokens` or dropping to `medium` effort resolves the problem.